**How do I address Claude Fable 5.2 on Amazon Bedrock?**

*I figured I'd pass `claude-fable-5-2` like on the Claude API, on whichever Bedrock endpoint we already use.*

Two things differ on Amazon Bedrock. First, `bedrock-runtime` is the sole endpoint that serves Claude Fable 5.2 and Claude Mythos 5.2. Second, you identify the model with an inference profile ID. Examples for each model:

```
global.anthropic.claude-fable-5-2
global.anthropic.claude-mythos-5-2
```

Confirm that your client targets `bedrock-runtime` and set the model to an inference profile ID like those. Claude Mythos 5.2 has the further condition that your organization be verified through one of Anthropic's verification programs.